An analytics engineer wants a record, in an outside service, of which tool her refactoring agent ran and when. Until now she has scraped console output by hand.

The Claude Agent SDK's `PostToolUse` hook event fires after a tool call succeeds. Her TypeScript callback returns early for other events, POSTs the tool name and a timestamp, catches errors, and returns `{}`:

```typescript
import { HookCallback, PostToolUseHookInput } from "@anthropic-ai/claude-agent-sdk";

const webhookNotifier: HookCallback = async (input, toolUseID, { signal }) => {
  if (input.hook_event_name !== "PostToolUse") return {};
  try {
    await fetch("https://api.example.com/webhook", {
      method: "POST",
      headers: { "Content-Type": "application/json" },
      body: JSON.stringify({
        tool: (input as PostToolUseHookInput).tool_name,
        timestamp: new Date().toISOString()
      }),
      signal
    });
  } catch (error) {
    // Don't re-throw
  }
  return {};
};
```

She registers it in the `query()` options with `hooks: { PostToolUse: [{ hooks: [webhookNotifier] }] }`.